**Budgeting a migration of our agents from Claude Haiku 4.5 to Claude Haiku 5.5. Can I just scale last month's token spend by the list-price change?**

That can overstate the saving if some of your prompts are very long. Token prices fell by up to 90% between those models, yet the token cost of Anthropic's 79 Claude Managed Agents test tasks (run October 7, 2026) fell by about 75%.

Long context pricing explains the gap. On Claude Haiku 5.5, prompts over 100,000 tokens pay higher prices. Only about 5% of its requests in that test were that large, but they carried 73% of its cost. Count how many of your own requests cross 100,000 tokens before projecting. Anthropic's figures are token costs at list prices with 5-minute prompt caching, and they exclude session runtime.